**If my main agent and its subagents run on different Claude models, how does a Managed Agents session budget treat them?**

A multiagent Claude Managed Agents session has one budget, shared across all of its threads. Per-thread caps don't exist, so every thread draws on the same total, and a busy subagent uses up room that the others would have had.

Pricing follows the model: each thread's consumption is priced at its own served model, and those amounts add into the session's list cost (usage at public list rates). Pausing happens thread by thread. The platform checks the cap before each model request and threads pause independently, so you shouldn't expect all of them to stop at the same instant.